**Quick check: when I list Managed Agents agents on Amazon Bedrock, the model entry is just the ID?**

Yes. In the beta Claude Managed Agents API for Amazon Bedrock, the model of an agent in a list is a `BetaManagedAgentsBedrockAgentListItemModel` object, and it holds the model's ID only. A call to `GET /anthropic/v1/agents` can therefore tell you which model each agent uses, but it does not show the model's other settings. To read those, retrieve the individual agent with `GET /anthropic/v1/agents/{agent_id}`. The same limit applies to the list item as a whole, which omits fields such as `system`, `tools` and `metadata`.